To call the Zoom API once OAuth authorization is done, an app attaches the token it received to the request as a bearer credential. A call such as `GET https://api.zoom.us/v2/users/me` therefore carries the header `Authorization: Bearer {ACCESS_TOKEN}`. This differs from the token request itself, which uses `Authorization: Basic {Base64(ClientID:ClientSecret)}`. The bearer-header pattern for Zoom access tokens is shown in the zoom-oauth skill of the partner-built Zoom plugin for Claude.